**Troubleshooting: setting up Agent Skills during the October 2025 beta**

Agent Skills are organized folders of instructions, scripts and resources that Claude loads dynamically to carry out specialized tasks. They launched on October 16, 2025 as the `skills-2025-10-02` beta. The entries below describe the feature as it launched.

**A Skill is set up but cannot be used.** Check the code execution tool first. Skills required that tool to be enabled, and the condition covered every Skill, whether Anthropic built it or the developer did. Confirm as well that the integration had opted into the `skills-2025-10-02` beta.

**No prebuilt Skill matches the file type.** The Anthropic-managed set in the initial release handled four formats: PowerPoint (.pptx), Excel (.xlsx), Word (.docx) and PDF. A task on any of those four could rely on a prebuilt Skill with nothing to author.

**The prebuilt Skill works on the file, but the company's own procedure is missing.** House knowledge belonged in a custom Skill. Developers packaged domain expertise and organizational workflows, such as the steps a sales team follows to assemble a quarterly deck, and uploaded the result through the Skills API at the `/v1/skills` endpoints. The code execution requirement held for these uploads too.

**The team reaches Claude through Azure and is unsure that Skills exist there.** Agent Skills were on the feature list of Claude in Microsoft Foundry when it launched for Azure customers on November 18, 2025. That launch exposed the full Messages API, which also included tool use, the Files API, PDF support, extended thinking, and 5-minute and 1-hour prompt caching.